A head of engineering asks Devon, who runs the on-call rotation, for evidence that having Claude in the incident channel is paying off.

Anthropic's On-Call Kit (anthropics/oncall-kit) defines two levels of measurement, both in `eval/replay.md`. Per incident, every diagnosis must carry evidence links, the human cross-examines it, and within the hour the metrics either return to baseline or they don't. Per playbook, meaning the drafted investigation guidance for a class of failure, the team replays held-out historical incidents and grades the results. Held-out incidents are past ones never used in drafting.

For the report, Devon tracks three figures over time: agreement rate, time-to-first-response and escalation rate. After any substantial playbook change, he re-runs the replay.